**How connector access is calculated on Claude Enterprise plans**

On Claude Enterprise plans, custom roles decide which connectors, such as Slack, Google Drive or Jira, and which tools on those connectors a member can use. These connector permissions apply only to members whose role is set to "Custom." Whether such a member can call a given tool is settled in four layers, evaluated in order.

1. **Role grant.** Each role sets a connector or an individual tool to "Always allow," "Always ask," or "Blocked."
2. **Combination across roles.** A member whose groups supply several custom roles receives the most permissive grant for each tool. Connector permissions add up in the same way that capabilities do.
3. **Organization-wide tool policy.** The per-tool policy set for each connector under Organization settings > Connectors acts as a ceiling. Claude compares it with the combined role grant and applies whichever is stricter, so roles can narrow access but never extend it beyond the policy.
4. **The member's own setting.** The first three layers yield the member's effective ceiling, which limits the choices in their personal per-tool approval menu.

The last two layers combine as follows:

| Policy | Highest role grant | Effective ceiling | Personal options |
|---|---|---|---|
| Always allow | Always allow | Always allow | Always allow, Needs approval, Blocked, and Always ask if available |
| Always allow | Always ask | Always ask | Needs approval, Blocked |
| Always ask | Always allow | Always ask | Needs approval, Blocked |
| Always allow or Always ask | Blocked | Blocked | Tool grayed out |
| Blocked | Any | Blocked | Tool grayed out |

The second layer takes the loosest value among roles, while the third takes the tightest value between roles and policy.